Why would "please stop your runs" and "please continue your runs" both be rejected with a 400? In Claude Managed Agents (beta), each request travels to the agent as a `user.message`, so whatever blocks messages blocks both. One such block is a session that has hit its budget. The fix is the same for either request: raise or remove the budget, then send the message again. The state to check for is `idle` with `budget_reached`.